A nonprofit's developer keeps a register of security exceptions that the team has knowingly tolerated. He builds it from API results and wonders why one recorded exception does not appear.

In the Claude Compliance API's security posture response (`GET /v1/compliance/organizations/{organization_id}/security_posture`), such an exception is an Accepted risk attestation. On an automatic control, its visibility depends on the check. When the check fails and the attestation is in effect, the response shows it, with `status` `failed_check_accepted_risk` and `rating` `passed`. While the check passes on the accepted value, `attestation` is `null`, the status is whatever the check gives, and the rating is `passed`.

```python
live = [c for c in posture["controls"]
        if c["status"] == "failed_check_accepted_risk"]
```

This Python filter lists automatic controls that pass only because of an accepted risk. It does not list every accepted risk ever recorded.